**Users can switch models mid-chat in our product. When a thread hops to Claude Opus 5.6, what history should go with it?**

All of it. Whenever a conversation changes models, keep sending the full history in your Messages API requests. That rule holds for a migration to Claude Opus 5.6 from any starting model.

Two further rules apply if you're migrating from Claude Opus 5.5, 5, 4.8, 4.7, 4.6, 4.5, 4.1, Claude Sonnet 5.5, or Claude Sonnet 5. Leave earlier turns exactly as they were, and send back every thinking block that the model returned. Look through your code for anything that rewrites past messages or filters thinking blocks out before the next request, and remove that behavior.